`/v1/compliance/apps/sessions/remote` is the path of the Compliance API's remote session endpoints, which return sessions running in the cloud in Anthropic-managed environments. The family also takes in two groups that fall outside that description: Claude Tag sessions on a self-hosted runner pool, and sessions in the new projects experience, wherever they run (both products are covered in beta). The other family, at `/v1/compliance/apps/sessions/local`, returns sessions that run on users' machines. Both are limited to Claude Enterprise organizations.